Claude Tag follows an approved rollback with the fix for the incident. In the on-call workflow, the on-call engineer first approves the rollback in the alert's thread, and Claude runs it and confirms the recovery. Later, Claude posts the fix as a draft pull request, together with an incident summary page. The code host is one of the tools connected when Claude Tag is set up in the on-call channel.